**Hi all, first week on the Claude API. A request that ran fine yesterday now returns `thread_unsupported_request`, and all I did was add `thread`. Where do I look?**

Look at `error.details.unsupported` in the error body. When that field is present, it names the feature that message threads can't be combined with. Message threads are a Messages API beta (header `message-threads-2026-08-12`), and a request that is valid without `thread` can fail with it. There are two ways forward: remove the named feature and keep the thread, or keep the feature and send the request without the `thread` field, carrying the full conversation as you did yesterday. The field can be absent. This 400 arrives before the model runs, so no tokens were used.